A Claude Managed Agents session object in Go exposes `ID` and `Status`, and the `ID` is also what a trace link is built from. Once `client.Beta.Sessions.New` has returned without error, both values can be printed, followed by the link to the run's trace on platform.claude.com.

```go
fmt.Printf("Session ID: %s, status: %s\n", session.ID, session.Status)
fmt.Printf("Trace: https://platform.claude.com/workspaces/default/agents/sessions/%s\n", session.ID)
```

That link assumes the API key belongs to the Default workspace. For a key from any other workspace, the workspace ID replaces the word `default`.